Ten seconds after adding her workspace to the company's trace export settings, a developer of a museum audio-guide app refreshes the observability dashboard and sees nothing from Claude. She starts writing her own logging wrapper around each call.

The wrapper can wait. With OpenTelemetry, the Claude API emits a span for each model request and each tool use that it runs, and it sends the spans to a destination, a setting that holds an observability platform's OTLP endpoint and how to authenticate with it. Two checks apply when no API spans show up. First, confirm that a destination covers the audio-guide workspace and that the destination is enabled. Second, allow for the delay: once a destination begins to cover a workspace, that workspace's spans can need up to a minute to arrive. She should wait out that minute before treating the empty dashboard as a fault.